Grant-report instructions at a wildlife nonprofit work well for the developer who wrote them, though he always phrases his requests to Claude the same way. Three program officers are about to need the same help.

Team feedback is part of developing an Agent Skill on Claude Platform, where a Skill is a set of instructions that Claude loads from `SKILL.md` when relevant. He shares the Skill with his teammates and observes how they use it. Then he asks three questions:

- Does the Skill activate when expected?
- Are the instructions clear?
- What's missing?

Incorporating their answers addresses gaps in his own usage patterns. A program officer who asks for a "funder update" instead of a "grant report," for example, may show whether the Skill activates for a request that he never makes himself.